**Revocation of a Claude Enterprise MCP tunnel connect token**

Revocation ends the life of a connect token, the credential that the tunnel client in an MCP tunnel stack reads at startup. In Claude Enterprise, an Owner performs it, and both the Owner and Primary Owner roles count. During a planned replacement, hold the request until every install of the tunnel stack has stopped using the old token, because an install disconnects when its token is revoked. A leaked token is a different case and is handled by the procedure for responding to a leaked credential.